Gareth maintains Group Policy for a manufacturing plant. A teammate mentions a Claude Desktop setting that doesn't appear in his policy editor, where the Claude definitions were loaded some time ago. He also wants to know whether the policies he already built have gone stale.

They have not. Profiles and Group Policy Objects built on an earlier Claude template keep working. A template here is the exported list of settings that a management tool can set.

To use a setting that only a new ADMX template lists, Gareth has to replace the earlier template. He exports a current one from **Developer → Export Configuration Template…** with the **Group Policy template (ADMX)** format, then overwrites these two files in his Group Policy central store:

```
Claude.admx
en-US\Claude.adml
```